Mei is prototyping an interactive fiction engine and wants to branch one conversation with Claude into alternative storylines. Her code uses the V2 session API on TypeScript Agent SDK 0.2.x, with its `send()` and `stream()` cycle, and she cannot find a way to split a session there.

The V2 session API does not support every feature of V1, the `query()` API. Two things require the V1 SDK: session forking, which is the `forkSession` option, and some advanced streaming input patterns. Since branching is what Mei needs, she should build that part on V1.

Moving also fits the upgrade path. V2 was experimental and is no longer supported; Agent SDK 0.2.x is the last version that includes it, and 0.3.142 removes `unstable_v2_createSession`, `unstable_v2_resumeSession` and `unstable_v2_prompt`. Migration uses `query()` and the session options it accepts.